A developer inherits a contract-drafting service and notices that its Claude API calls send `anthropic-beta: skills-2025-10-02`. The release calendar is full, and he needs to know whether this requires urgent work.

The header belongs to the beta period of the Skills API, which manages Agent Skills: folders of instructions, scripts and resources that extend Claude. That API has left beta and no longer requires a beta header. Moving off `skills-2025-10-02` is optional. Requests that include the header continue to work and still return the beta response shapes, so the service runs as before until someone changes it.

Dropping the header switches those requests to the current shapes, for example `display_name` in place of `display_title`. The developer can schedule the removal for when the parsing code is ready for the new fields.